**Just checking before I try it: the Bitmovin connector for Claude lists Stream Lab tools for both creating and deleting streams, correct?**

Correct. The connector's listing in the Claude marketplace shows three Stream Lab tools: `streamlab_createStream`, `streamlab_createStreamTarget` and `streamlab_deleteStream`. Two of the names begin with "create" after the prefix, one for a stream and one for a stream target, and the third begins with "delete" and refers to a stream. The prefix is written `streamlab_` as one word. Bitmovin's listing also names running Stream Lab tests among the things the connector lets you do in Claude.